`version`, `vault_ids` and `resources` are the optional values that a Managed Agents session can name when you start it from Terraform outputs. `version` is the agent's version, and `resources` holds any memory stores to mount. Two other values are required: the agent's `id` and the `environment_id`. With the Anthropic Terraform provider, output whichever of these you use from your configuration.